Input trimming, in Anthropic's cost measurements for the Claude Platform, means two techniques used together: image resizing and tool search. Anthropic tested it on Claude Sonnet 5 on August 19, 2026, with three runs per setting and thinking left at the model's default. Added on top of prompt caching, input trimming lowered a 20-issue triage job from $0.57 to $0.42 USD a run, a 26% reduction. On the long variant of the same job it lowered the cost from $1.38 to $1.09 USD a run, or 21%.